**Does my STS client need a region for Claude API federation?**

*I've always thought of STS as a global service, so I create the client without one.*

For this call, think regional. `GetWebIdentityToken`, the AWS STS operation that issues the identity token for Workload Identity Federation with the Claude API, is available only on regional STS endpoints. When the client complains that the operation does not exist, there are two things to fix. First, pin the client to a region such as `us-east-1`. With boto3 in Python:

```python
import boto3

sts = boto3.client("sts", region_name="us-east-1")
```

Second, confirm that the AWS SDK version installed in your workload includes the `GetWebIdentityToken` API, since a region setting cannot help a version that lacks it.